**Someone mentioned letting Claude "zoom in" on an image. What does that mean in practice?**

It means giving Claude a tool it can call when it wants a closer look at part of a picture. The Claude Cookbook notebook "Giving Claude a zoom tool for reading fine image detail", published November 22, 2025, builds one in Python with `claude-fable-5` as its model. When Claude asks about a region, the tool crops that region out of the full-resolution original image and returns the crop magnified, so the small detail becomes legible. Claude needs this help because it otherwise sees an image only once, at a fixed effective resolution, and a detail that is too small at that resolution cannot be recovered by prompting.